The founder of a small online course platform wants to know whether students are clicking a button that does nothing. His worry is that nobody ever added tracking code for that button, so the question may be unanswerable until a developer sets it up.

Fullstory's listing for its Claude connector says this is often unnecessary. Fullstory autocaptures clicks, page views, form inputs, console and network errors, and frustration signals, specifically rage clicks and dead clicks. Because these are recorded automatically, many questions need no instrumentation (custom tracking code) at all. The listing says many questions, which leaves room for some that do need it. The founder can add Fullstory to Claude and ask about dead clicks on that button, drawing on data that was already captured.